A backend developer who works in Claude Code all day has been asked to help triage her team's failing end-to-end tests. She would like the testing tools inside the assistant she already has open.

TestDino is packaged as a Claude Code plugin. She first adds the marketplace that lists it, then installs the plugin from that marketplace:

```text
/plugin marketplace add testdino-hq/TestDino-Plugins
/plugin install testdino@testdino-plugins
```

The install loads two things: the TestDino skills and the remote MCP server, the hosted service that connects the agent to TestDino test data. She then starts a new chat and signs in when prompted, and the TestDino tools become available. Sign-in uses her TestDino account, which needs workspace access with a project.